A project coordinator keeps getting AI drafts built on wrong guesses about what she meant. Oscar Estrada, Senior AI Creative Technologist at HubSpot, described a habit that addresses this when he builds documents in Claude Cowork. He provides multiple inputs, including Slack messages, documents, Asana tasks, and anything else that can be connected to Claude. What he finds most helpful is having Claude list its assumptions and ask any questions it needs before building the doc. He also said Cowork makes docs easy to edit without copying between the artifact and a separate file. When he creates one type of document multiple times, he usually makes a skill for it, which he said gets him over 80% of the way there.